To react when the command channel changes status, a web app built on the Zoom Video SDK registers a handler that accepts a single `ConnectionState` value as its payload. Incoming messages on that channel arrive through a separate event, `command-channel-message`. The one that reports status changes, as documented in the events reference of the Zoom plugin for Claude, is named `command-channel-status`.

```typescript
client.on('command-channel-status', (payload: ConnectionState) => { /* handle */ });
```